**Is there a way back to following the newest version?**

There is none. After an organization-owned Claude Enterprise plugin is fixed to a version, it can be re-fixed to that version or another, but the fixing itself cannot be removed. It may have come from an administrator picking a version in claude.ai, from a member's or administrator's publish into the plugin going through, or from a Plugins API request to `POST /v1/organizations/plugins/{plugin_id}` that chose a version. This permanent state is called a pin and appears as `served_version_pinned: true`.